Gather the right identifier before connecting a cloud account to your Anthropic organization. For Azure, have both the directory (tenant) ID and the subscription ID. With Google Cloud, the project number is the wrong value and the project ID is the right one. For AWS, bring the account ID of 12 digits and expect to answer **Which kind of AWS account is this?** You enter these in the Verification Portal after opening your linked accounts and clicking **Link account**.